**Reading two edits side by side: a test run on the Claude API**

Job 12 runs a test suite as an async tool call. In both scenarios, Claude's response is empty and the application leaves it out of `messages`, so the job's final result goes into the last `user` message.

**Edit one.** That message holds the first running result, the block that first marked the call as running. It is overwritten entirely:

```json
{"role": "user", "content": [{"type": "tool_result", "tool_use_id": "toolu_01", "content": "Job 12: 227 passed, 1 failed: test_login"}]}
```

The API accepts a block that merges both texts, but here a statement that the work is still running can lead Claude to call `wait` without reporting the outcome.

**Edit two.** This time the message holds a progress update, a late result that is still running and carries output:

```json
{
  "type": "tool_result",
  "tool_use_id": "toolu_01",
  "content": "Job 12: 120 of 228 tests done so far. FAILED test_login",
  "status": "running"
}
```

The replacement block combines this output with the new output and takes the new result's `status`. Dropping the old text would lose it. Keeping "so far" is fine, since the API tells Claude the `status` of a late result.

Updates like this one have a price: each takes a request and a response from Claude. Gathering whatever arrives between requests into one block keeps their number down.

**On a message thread.** Neither edit can be made in place, because a later request can't change an earlier message. The application makes the change in its own copy and replays the conversation in a new thread.